**How a host finds out which skills an MCP server has**

Reading an Agent Skill by URI works only once the URI is known, so a host application needs ways to discover skills (folders of instructions anchored by `SKILL.md`) on a Model Context Protocol server. The Skills Extension proposal SEP-2640, dated 2026-04-23 and now Final and historical, supplies two. A server may, at its option, point to a skill from its instructions. A host can also ask the server to enumerate its skills, and that route exists on every server declaring the extension. The enumeration method is named `skills/list`.